**Q: If a Claude Code safety event says `"user_rejected"`, a human clicked no, right?**

Not necessarily. In the OpenTelemetry event `claude_code.safety_event`, `"user_rejected"` applies to prompts that had no category (no `category` value names their check) or that only a hook required. It is used when someone declined or dismissed such a prompt, and also when a `canUseTool` callback or a `--permission-prompt-tool` tool denied one. A programmatic denial can therefore carry the same label as a person's refusal.

The detail attribute for this category is `decision_source`, which records who or what decided. The category describes events from Claude Code v2.1.307 through v2.1.311. Claude Code v2.1.312 and later no longer send safety events, so refused tool calls are found on `tool_decision` events.